An aquarium's IT coordinator plans a spring cleanup because claude.ai refuses both a new connection and a new certificate. MCP tunnels in Claude Enterprise have two capacity limits that an Owner (Owner or Primary Owner) sees: **Limit of 10 tunnels reached** and **Limit of 2 certificates reached**. Freeing a slot has consequences in each case, so the Owner does it with the person who runs the tunnel stack.

- **Tunnels:** Remove one that nobody uses. Removal archives the tunnel, and archiving is permanent. The Anthropic account team can also be asked about this limit.
- **Certificates:** Revoke an unused one. Once a certificate authority (CA) is revoked, requests fail immediately on any install that still uses it. They keep failing until an Owner adds the CA again or the team replaces it.